Now and then, the Copy button of a retirement-toast writer puts only the first two-thirds of a speech on the clipboard. The button copies whatever text the page has pieced together from the incoming fragments.

Those fragments are `event_delta` events from live previews in Claude Managed Agents (beta), and previews are best effort. Under load, the server may shed deltas for an event. The client is left with a contiguous prefix, meaning the opening of the text with no holes in it, and no further deltas arrive for that event. The buffered `agent.message`, emitted after the model request finishes, still arrives complete and is the authoritative record. An accumulated preview must never be treated as final. The page should wait for the `agent.message` whose `id` matches the deltas' `event_id`, replace the preview with that message's content, and only then enable Copy.